**Why a removal can be blocked**

To keep a tenant from ending up with no administrative access at all, Claude for Government refuses to remove an administrator who is the only one left. A second block applies after single sign-on is connected: if just one administrator has an address at a verified domain, that person can't be taken off. Both rules govern the tenant administrator list, managed on the Admins page of the tenant admin portal.